An on-call assistant for a hosting provider uses Claude Haiku 5.5 to investigate alerts: it pulls logs, reads metrics, then pulls more logs. To shorten the wait, a developer wrote a trick that lets Claude reason before the first lookup and cuts reasoning off for the lookups that follow.

The trick changes `thinking.type` at the wrong moment. On the Messages API, that setting should change between conversation turns and not during a tool loop, the run of tool calls and results that Claude works through before its final answer. The assistant should pick one value when the engineer sends a message and hold it until Claude has finished responding.

If the next message is routine, that new turn can send `thinking={"type": "disabled"}` in Python, which Claude Haiku 5.5 accepts at `high` effort or lower. Even a well-timed change makes cached messages miss.